**I put the MCP Inspector behind a reverse proxy and now I get 403s. It works fine on localhost. What's blocking it?**

If your proxy rewrites the `Host` header, that is the likely cause. The MCP Inspector's web backend answers `403` to any `Host` value it does not accept. These are always accepted:

- `localhost` and `*.localhost`
- IPv4 literals and bracketed IPv6 literals
- the bind host, unless it is a wildcard
- the hostname of every `ALLOWED_ORIGINS` entry

Any other name has to be listed in `MCP_INSPECTOR_ALLOWED_HOSTS`, which takes extra hostnames separated by commas:

```bash
MCP_INSPECTOR_ALLOWED_HOSTS=inspector.example.com,tools.example.com mcp-inspector --web
```

Write bare hostnames there, since an entry with a scheme, port, path, wildcard or whitespace is dropped with a warning.